Before anything new ships to an agent that many teams share, the shared end-to-end eval has to be run. That eval belongs to one small central team, which also holds the system prompt and reviews anything new. Skills and tools belong to the domain teams, each of which names a responsible person and delivers an eval with every skill. This division is the ownership model given in Step 5, Upkeep, of Anthropic's single-agent-loop-kit, as the short version of `templates/CONTRIBUTING-skills.md`.